A builder brief in Claude Academy's "AI Fluency for builders" course is a reusable context document for AI, and it should cover four key areas. The first is what is being built and who it is for. The second is the builder's role and what they own. The third is constraints, including team size, stack, timelines and non-negotiables. The fourth is where the builder wants AI involved and where they do not.